**Getting plugins back after a marketplace is ignored**

Restoring plugins from a marketplace that Claude Code reports as `is added but ignored` usually takes three steps: removing the catalog, adding it again from a supported source or a local path, and reinstalling each plugin. The reinstall is needed because removal also uninstalls the marketplace's plugins. Follow the fix printed in the message too, and note that a refused name stays refused when reused. The shell command that starts the process is `claude plugin marketplace remove <name>`.